**Four beliefs about the Anthropic Go SDK that turn out to be wrong**

*"Ten minutes is the most any call can take."* The Anthropic Go SDK has two default 10-minute limits, and both are measured per attempt, meaning per individual try at a request. A non-streaming Messages attempt times out after 10 minutes. Separately, for any request to the Claude API, the default HTTP client waits at most 10 minutes for response headers. A call that gets retried spans several attempts.

*"A stream is cut off at minute ten."* Neither limit caps how long a stream runs in total. What ends a started stream by default is silence: 5 minutes with no data. Pass `option.WithStreamIdleTimeout()` to the client or the request to change that, with `0` removing the limit. A ceiling on the whole streaming call comes from a context that has a timeout.

*"A context timeout silences the `streaming is required for operations that may take longer than 10 minutes` error."* It does not. For code that stays non-streaming, the setting that prevents the error is a non-zero `option.WithRequestTimeout()` given directly to the client or request. Pick a value long enough for the response, and remember that an idle connection can still drop. Waiting more than 10 minutes for headers additionally takes your own client, such as `&http.Client{}`, supplied through `option.WithHTTPClient()`.

*"If a create call returned an error, nothing was created."* With a method such as `client.Beta.Agents.New()`, a server error, or a connection that dropped or timed out after the request went out, leaves the outcome open. The API might have made the resource, so look for it before calling again or you risk a duplicate.